**Timeouts per tool type?**

*Claude Managed Agents, async tools. Just the numbers, please.*

Calls keep their time limits under async tools (beta, header `managed-agents-2026-04-01`):

| Call | Time limit |
| --- | --- |
| `bash` | About 5 minutes |
| MCP tool | About 4 minutes, or about 5 if the MCP server keeps streaming its response |
| Other tools that `EnvironmentWorker` or the session tool runner runs | 325 seconds in the latest SDK version |
| Custom tool call that your code answers without either helper | No time limit of its own |

The 325-second figure depends on one of those two SDK helpers running the tool. One case falls outside the table: async tools change the time limit for a call that becomes an MCP Task.